**Worked example: revising an Executive Summary under cim-builder**

Suppose an analyst is drafting the Executive Summary of a Confidential Information Memorandum (CIM) with cim-builder, a skill in the Investment Banking plugin of Anthropic's anthropics/financial-services repository. The draft already has three of the four required items: a company overview (what the company does and why it wins), a financial summary of headline revenue, EBITDA (earnings before interest, taxes, depreciation and amortization), growth and margins, and a transaction overview with what is being sold and the indicative timeline. The investment highlights, 5-7 key selling points, remain.

The first highlight reads "Strong growth". The skill requires data behind every claim, and its own illustration rewrites that phrase as "Revenue grew at a 15% CAGR from 2021-2024", where CAGR is the compound annual growth rate. The analyst substitutes the company's real figure and keeps the tone professional, factual and compelling but not hyperbolic. A chart fits here, since the skill asks for visuals on financial trends, market size and competitive positioning.

Next the analyst checks coverage. According to the skill, every buyer cares about growth potential, margin profile and defensibility, so the highlights must address all three. The narrative explains why the business is attractive, defensible and positioned for growth, and it has to support the asking price because the CIM sets expectations on valuation.

Finally, suppose the business has a material issue and its financials carry a pro forma adjustment. The skill calls the CIM a sales document that leads with strengths, but it says not to hide material issues, since buyers will find them in diligence. The adjustment is clearly labeled and explained, as any financial normalization would be.